**Porting a report script from Python to Java and Go**

*My Python code tests `claude_project_id` and `tags` for `None` in Usage and Cost Analytics API rows. What are the equivalents elsewhere?*

Names and empty values both vary by SDK:

| SDK | Project ID field | Empty project ID | Empty tags |
| --- | --- | --- | --- |
| Python | `claude_project_id` | `None` | `None` |
| Ruby | `claude_project_id` | `nil` | `nil` |
| Java | `claudeProjectId` | `Optional.empty()` | `Optional.empty()` |
| Go | `ClaudeProjectID` | `""` | `nil` |

PHP names the field `claudeProjectID`, and C# names it `ClaudeProjectID`. The `tags` field becomes `Tags` in C# and Go.

Go needs the most care, because its two fields are empty in different ways: test the project ID for an empty string and `Tags` for `nil`. Reports by project and project tag are in beta under `analytics-usage-cost-2026-08-24`.